Listeners that get attached more than once, or that get detached too early, are the likely cause when events in a Zoom Meeting SDK app on Android seem to behave randomly. A developer seeing that symptom should look at where listeners are added and removed. The link between the two comes from the fast decision tree in the Meeting SDK Android 5-Minute Preflight Runbook of the Zoom plugin for Claude.